A sales operations lead is about to introduce contract search through Claude to twelve account executives. Their access in Ironclad differs from person to person, and he wonders whether he must sort out separately who sees which results, or whether two people asking the same question would be shown the same agreements.

In Ironclad Contracts, a plugin in the Claude marketplace, the scoping happens automatically. The search offered by Ironclad's MCP server is an extension of Ironclad's own contract search, and its results are limited according to each user's permissions. An account executive who asks Claude a plain-language question therefore gets results that reflect that person's own access. Ironclad describes the benefit this way: a team spends less time searching and more time acting on what it finds.